A person who already knows the wording of every skill, command, and connector for a Claude plugin doesn't need to describe the job and have Claude draft it, which is what **Create with Claude** does. That person can write the pieces directly in an editor, after completing a form that asks for a name and what the plugin helps with. In claude.ai and the Claude desktop app, this route appears in the plugins **Add** menu as **Create a plugin**.